A woman who runs a small online shop for handmade ceramics wants more visitors from search engines. She would like to know which search terms are worth chasing, where her pages sit in the results, and whether something on her site is holding it back. She already works in Claude and would prefer to ask these questions there.

OpenRush is a plugin listed in the Claude marketplace for this kind of work. Its listing describes it as "SEO and competitor analysis with live search data" and names four areas: keyword research, rank tracking, gap analysis and site audits. SEO, or search engine optimization, is the work of getting pages found in search results. Her three questions map onto keyword research, rank tracking and site audits, while gap analysis covers the comparison with competitors. She adds the plugin from its marketplace page with the "Add to Claude" button.